New volunteers at a nonprofit report that the sign-up URL on the internal wiki no longer lets them into the group's Claude organization. The help desk technician who pasted it there months ago has not touched it.

He can look for the cause in Anthropic's Compliance API. The feed at `GET /v1/compliance/activities` has three types for the organization invite link: `org_invite_link_generated` when a link is generated, `org_invite_link_disabled` when it is disabled, and `org_invite_link_regenerated` when it is regenerated. Regenerating the link invalidates the previous one, so an `org_invite_link_regenerated` entry would mean the wiki copy must be replaced with the new link.

```http
GET /v1/compliance/activities?activity_types[]=org_invite_link_generated&activity_types[]=org_invite_link_disabled&activity_types[]=org_invite_link_regenerated
```

The request returns activities for the authenticated tenant, which is the caller's parent organization or, without a parent, the organization itself.